Clinical trials from ClinicalTrials.gov and international registries, among them ChiCTR, CTRI, EU-CTR, JPRN and IRCT, number 1.2M+ in one data collection available to Claude, according to the Amass Connector listing. The collection links its trials to drugs, diseases, publications and regulatory outcomes. Within the Amass Connector, where such collections are called Cores, this one goes by the name TrialCore.